A food-delivery company uses Claude for three jobs: menu tagging, courier messages, and a live support chat. It is moving from its direct Anthropic account to access through Google Cloud, and the engineer has booked a midnight outage to flip everything at once.

The outage isn't needed. The existing Anthropic organization and the new one created for Claude Models on Google Cloud (Anthropic managed) are independent of each other, and both can serve traffic at the same time. Menu tagging could move this week and the support chat much later. Meanwhile the old organization continues to be billed as it is today.

Before production traffic shifts, the engineer should check the rate limits for the Anthropic managed offering. They appear in the Claude Console at `platform.claude.com/spending/rate-limits`. Ramp limits also apply, capping how quickly the organization's token usage on a model can grow.